Sentence supports, as the `k12-lesson-plan-creation` skill in anthropics/k12-teacher-skills defines them, are plain text placed where students write. They take one of two forms. A starter gives the student words to begin from, such as "One central idea is…". A fill-in frame has blanks sized for the student's handwriting. In either form, the skill's output contract says that a support "helps the student start, not answer", and it never pre-fills what the task asks for.